**The company I cover is private, so there's no 10-K. I assume that rules out the financial modeling task in the initiating-coverage skill?**

It doesn't. Task 2, Financial Modeling, in the initiating-coverage skill (equity-research plugin of Anthropic's financial-services repository) requires access to company financial data, and it accepts three kinds. For a private company, financial statements or available estimates qualify. For a public company, the input is the latest 10-K from SEC EDGAR. Alternatively, you can provide pre-extracted historical financials yourself.

With that data, the task extracts historical financials and builds an Excel model with projections and scenarios, following the instructions in `references/task2-financial-modeling.md`. The Task 1 company research is optional and serves as business context, so the model can be built without it.